Requesting access comes before writing any code when the goal is to use Claude Mythos 5, because an unverified organization does not have the model available. The request takes the form of an application. The organization identifies its use case, finds the program at Anthropic that covers it, and applies there. These are Anthropic's verification programs, and the Cyber Verification Program is among them.